`read:org_audit` is one of three scopes that let an Enterprise Admin API key use the beta IP allowlist endpoints of the Claude Admin API. It permits reading the list along with other organization data. The other two are specific to the allowlist: `read:ip_allowlist` reads the list, while `write:ip_allowlist` both reads and replaces it. A Claude Enterprise key needs just one of the three to call the endpoints.